**Timeline: one session that audits 400 product manuals**

In Claude Managed Agents (beta), dynamic workflows let an agent write a workflow and start a run that spreads a many-piece job across agents. This timeline follows one such session from the client's side.

**Creation.** The client creates the session with a budget, because this is its only chance: a budget can't be attached to a session that already exists. The cap covers the session's spend, workflow runs included. `max_list_cost.amount` counts cents, so the team's $40 ceiling is written `"4000"`. On the same scale, `"500"` is $5 and `"25000"` is $250.00, not $25,000.

**The request.** A `user.message` describes the audit. The agent decides to start a run, and `workflow_run.created` shows up on the primary thread's stream with a `workflow_run_id` that begins with `wrun_`. The workflow itself isn't visible to the client, and neither are the agent's calls that start and manage runs. The `workflow_run.*` events are the means of following progress.

**Work spreads out.** Threads (context-isolated event streams, each with its own history) are created by the server as the workflow needs them, with no client call. This agent has nothing in `workflows.predefined_agents`, so the workflow defines every agent that it runs.

**The cap is hit.** Spend reaches $40 and the run pauses. `workflow_run.status_idle` arrives without stating a reason. No webhook fires, since these events have none, and a client that wasn't reading the stream finds the event by listing the session's events.

**Resumption.** An operator raises the budget. The run that the budget paused resumes, and `workflow_run.status_running` is sent again. Removing the budget would have resumed it too.

**The end.** `workflow_run.status_ended` is always the run's last status event.